Each `configs` entry in the Claude Managed Agents toolset `agent_toolset_20260401` names a tool and switches it on or off. Its companion, `default_config`, carries the default `enabled` and `permission_policy` values. Give `web_fetch` or `web_search` the value `enabled: true` only if the job as described needs the web; a general-purpose or open-ended job leaves them off. In TypeScript, the `tools` entry looks like this:

```typescript
{
  type: "agent_toolset_20260401",
  default_config: { enabled: true, permission_policy: { type: "auto" } },
  configs: [
    { name: "web_fetch", enabled: false },
    { name: "web_search", enabled: false },
  ],
}
```